Three options are put to a business owner whose order sits below the vendor's minimum. The owner can buy the extra case that clears the minimum, hold the order until the next item comes due, or split the order across two vendors. In the example, Ferguson's minimum is USD 1,000, the order comes to USD 888, and the extra case is 40 filters for USD 148. These choices close the sample message in the inventory-planner skill, part of Anthropic's small-business plugin.